# Briefing: Where Evals Come From in commerce-builder

**Subject.** This briefing covers how commerce-builder, the Claude Code plugin in Anthropic's anthropics/commerce-agents repository, handles evals, the test cases run against a shopping agent or a merchant agent.

**Cases written flow by flow.** The command `/add-commerce-flow <flow>` extends an existing agent by one shopping or merchant flow. Besides copying that flow's skill and wiring up the tools the flow calls, it authors the flow's first eval cases, so a flow added this way comes with initial tests.

**The suite as a whole.** A separate command, `/author-commerce-evals`, builds the eval suite. It produces three things: a runner, a replay gate for CI (continuous integration), and the first ten cases. Those ten are written against the developer's own catalog.

**The rules behind the cases.** The skill `commerce-evals` holds the plugin's rules for evaluation. It addresses four topics: the shape of a case, the scorers, hostile fixtures, and the pattern for a run.

**A neighboring skill for merchant agents.** A merchant agent is the one a business's staff use to run the back office. The skill `commerce-merchant-operations` holds rules for staged changes, guardrails, host approval, metrics drawn from tool results, and marketplace scoping.

**Division of labor.** Two commands write eval cases, `/add-commerce-flow` for a single flow and `/author-commerce-evals` for the suite. The runner and the replay gate come from `/author-commerce-evals`.